An elevator-service firm has an agent that reads fault codes, looks up manuals and orders parts over several calls. Its developer asked Claude to work less hard, and the calls got shorter, yet words appear on the technician's tablet at the same pace as before. Did the change work?

It did what effort does on the Claude API. A lower effort level makes the model spend fewer tokens, at the price of some capability, and that shortens each call. Output speed, the rate at which tokens are written, stays about where it was.

There is a second effect to measure. In a loop like this one, the effort level usually changes the number of calls as well, so per-call timings don't tell the whole story. The developer sweeps the levels on the eval, looking at whole repair tasks and at quality.